Who needs to act before a Claude Enterprise customer can use the Compliance API? The answer depends on how the organizations are managed. In the standard arrangement it is the primary owner, and that single enablement covers all linked organizations together, with no need to repeat it for each one. When the customer runs under Centralized Management, the role that enables the Compliance API is a parent organization owner.